**Finding out why a turn wasn't resumed**

An unresumable turn never turns silently into a fresh one: the Claude API answers with an error. When that error is a 400 `invalid_request_error`, the status alone doesn't reveal whether the token was malformed, expired or missing, or whether the request changed. Clients of the Resumable Messages beta on Claude Platform get that answer from the code stored in `error.details.error_code`.